Farmers' market vendors use a stall app for two very different jobs: wording a price sign in a field with no reception, and crunching a whole season of sales at home. The developer fears this means two separate AI code paths.

One path is enough. Claude for Foundation Models, a beta Swift package for iOS, macOS, visionOS and watchOS 27 (all in beta), runs Claude through the same `LanguageModelSession` API as Apple's on-device model. Only the `model:` argument changes.

Sign wording belongs on the on-device model, which is fast, private and available offline but sized for lightweight tasks. The season review escalates to Claude, the choice for larger context, frontier reasoning, or server-side tools such as web search and code execution.

```swift
let claude = ClaudeLanguageModel(name: .sonnet5, auth: auth)
let session = LanguageModelSession(model: claude)
let response = try await session.respond(to: "Review this season's sales.")
```

Claude usage is billed to the developer's Anthropic account.